# How to Put a Managed Agent Under Version Control with `ant apply`

`ant apply`, a command of the Anthropic `ant` CLI, is the recommended way to define Claude Managed Agents resources. Each resource is a file in your repository, and the command creates or updates whatever differs.

**1. Check the CLI version.** Run `ant --version` and confirm 2.18.0 or later. Older releases can refuse to apply some agents and deployments.

**2. Write the agent** in `agents/summarizer.md`. The YAML frontmatter is the agent configuration, and the Markdown beneath it becomes the system prompt.

```markdown
---
name: Summarizer
model: claude-sonnet-5-6
tools:
  - type: agent_toolset_20260401
    default_config: {permission_policy: {type: auto}}
    configs:
      - {name: web_fetch, enabled: false}
      - {name: web_search, enabled: false}
---

You are a helpful assistant that writes concise summaries.
```

**3. Write the environment** in `environments/cloud.yaml`. The file contains the body of the environment create request.

```yaml
name: summarizer-env
config: {type: cloud, networking: {type: limited, allow_package_managers: true}}
```

**4. Preview.** This prints the plan with every field and leaves all resources untouched:

```sh
ant apply --dry-run -v agents/summarizer.md environments/cloud.yaml
```

**5. Apply.** Without those two options, `ant` shows the plan and prompts for (y)es, (n)o or (d)etails. The prompt requires a terminal.

```sh
ant apply agents/summarizer.md environments/cloud.yaml
```

**6. Commit `claude-lock.json`.** `ant apply` writes this file to record the ID of each resource.